A reporting analyst asks which transaction attributes a Tres Finance accounting rule can match on. The tres-erp-rule-suggestions skill of the TRES Finance plugin for Claude Code documents them in the `filters` object of the input to upsertRule, the MCP mutation that applies a rule.

The array fields are `assetClassNames`, `wallets`, `senders`, `recipients`, `platforms`, `tags`, `actions`, `contracts`, `specificIds`, `walletTagsSenders`, `walletTagsRecipients`, `financialActionGroups`, `contactGroupsSenders` and `contactGroupsRecipients`. Three more fields, `isInternalTransfer`, `fromDate` and `toDate`, are null in the skill's example.

Each `assetClassNames` entry has `id`, `name`, `symbol`, `isVerified` and `assetClassId`:

```json
"assetClassNames": [{"id": "Ethereum#verified", "name": "Ethereum", "symbol": "ETH", "isVerified": true, "assetClassId": null}]
```

To match only Ethereum, the analyst fills this field and leaves the other array fields empty.